An architecture practice outsources its security monitoring, and the developer of its internal drawing-notes assistant plans to list the contractor's address, on the contractor's own domain, as the person Anthropic can reach.

That plan fails on Claude Platform. The application for Enterprise Frontier Safeguards (EFS, in beta), submitted in Anthropic's Verification Portal, requires a security contact who is reachable 24/7. On Claude Platform the contact additionally has to be on the applying company's email domain, which rules out the contractor's address.

The developer should ask the practice's security team for a contact who meets both conditions: an address on the practice's own domain, and availability around the clock, nights and weekends included. Someone who answers only during office hours doesn't satisfy the 24/7 requirement. Since the answer comes from another team, it is best requested early.